Usage by linked customers is available to a Claude Platform OAuth app owner in two ways during the beta, one for code and one for people. Code on the back end reads usage with an Admin API credential. A person who prefers to look in a browser opens the Claude Console, where each customer's user profile is listed with its usage. That Console view is the User profiles page, at https://platform.claude.com/customers/user-profiles.